**Why an allowed tool call can still be denied (TypeScript Agent SDK)**

A tool call may be refused although the app's `canUseTool` callback returned `behavior: "allow"`, with a denial that finishes in these words:

```
updatedPermissions may hold at most 4096 updates, rules and directories in all.
```

Claude Code produces this when the approval carried too many permission changes and was therefore invalid. The count adds up the updates themselves plus every entry in their `rules` and `directories` lists. To fix it in a TypeScript Agent SDK app, trim the `updatedPermissions` array of the `PermissionResult` so the total does not exceed 4,096.